Users of a hotel-search assistant see a blank panel while it looks things up, and a product designer wants them to know it is working.

"Show the work" is the answer in Anthropic's guide to the anatomy of effective commerce agents (September 2, 2026), the second of its two ways to cut perceived latency, the wait before the screen does something. While the agent gathers context, the interface renders a short plain-language progress line for each step, for example "finding hotels near the water". The line can be built from a tool's existing arguments, such as the query for a product search, or from an added `user_facing_message` parameter that prompts the model to write it.

The guide compares two runs with the same agent, tools and prompt, differing only in the harness. Total time is about the same, but when the user first sees something is quite different.